Claude requests clicks and screenshots, but it is your application that performs them, and four things have to be supplied on your side. A user needs an API or UI to kick off the work. An agent loop must exchange messages with the Claude API and execute each `tool_use` block that Claude returns. Code has to implement the actions that those blocks name. Finally, the actions need a virtualized or containerized environment suited to computer use. A developer who assembles these four parts has built a custom environment for Claude's computer use tool.